Offering the safeguards to your own customers takes a specific approval from Anthropic; without it, use is limited to your organization internally. That limit belongs to the beta Enterprise Frontier Safeguards on Claude Models on Google Cloud (Anthropic managed), which only eligible organizations can get and which unapproved ones must apply for. Membership in the Cyber Verification Program is compatible. Certain other access programs aren't, so report your enrollments to Anthropic support or your account team.